A bike-share operator's developer wrote a logger that keeps two things from each failed call: the HTTP status and the error message. Now a request that changes Claude's setup for the dispatch team keeps failing, and she wants to escalate it with something more precise than pasted log lines.

Her calls go to the Claude Tag API, a beta for Claude Enterprise organizations only, sent with the header `anthropic-beta: experimental-claude-tag-2026-10-21`. When you contact support about a failed Claude Tag API call, include the `request_id`. That value is in the response body, which her logger has been discarding.

She changes the logger to store `request_id` next to the status, plus `error.details.error_code` when the response holds one. Then she reruns the failing request and quotes the recorded `request_id` in her message to support.